# Test plan: Claude features whose support is unconfirmed on a platform

"Unconfirmed" means a feature has not been verified as working or as missing on a platform. That differs from "not supported," and each unconfirmed case has its own handling. This plan covers three features.

## Cache diagnostics

- *Known to work:* the first-party Claude API, where it is generally available.
- *Known not to work:* Amazon Bedrock and Vertex AI.
- *Unconfirmed:* Claude Platform on AWS and Microsoft Foundry, both absent from the feature's docs.
- *Test:* send a request containing the `diagnostics` object on each of those two. Leave out beta headers, since the feature needs none. Ship code that depends on it only after the test passes.

## Server-side `fallbacks`

- *Known to work:* the first-party Claude API, in beta.
- *Known not to work:* Bedrock, Vertex AI and Foundry.
- *Unconfirmed:* Claude Platform on AWS, which the docs do not name.
- *Action:* use the SDK middleware for fallbacks on Claude Platform on AWS, and test that path.

## Thinking block-binding controls

These are the `thinking.block_binding` and `input_transformations` options.

- *Known to work:* the Claude API, Claude Platform on AWS, Bedrock and Vertex AI, all under beta `thinking-binding-controls-2026-08-01`.
- *Unconfirmed:* Foundry.
- *Test:* send the beta value on Foundry and record the outcome. Also exercise a strip-and-retry path, the approach for any platform that rejects the header.

Foundry and Claude Platform on AWS each account for two unconfirmed entries here, and cache diagnostics is the feature they share.